A C# developer at a freight-insurance firm has a Python teammate's note saying "make the whole toolset wait for approval," and can't find a matching top-level option on the agent.

Claude Managed Agents (beta) keeps permission policies, the rules for which tool calls can run, inside the agent's `tools` array, spelled `Tools` in C# and Go. They are set when the agent is created and can be changed later by updating it. A policy for a whole toolset goes in that toolset's entry, under a name that varies by SDK:

| SDK | Field |
| --- | --- |
| Python | `default_config.permission_policy` |
| Java, PHP | `defaultConfig.permissionPolicy` |
| C#, Go | `DefaultConfig.PermissionPolicy` |

The C# developer therefore sets `DefaultConfig.PermissionPolicy` on the `agent_toolset_20260401` entry in `Tools`, choosing `always_ask` so each call waits for approval.